A company adopting AI agents can transform piece by piece, run transformation in multiple places at once, or even spin up an AI-native mirror of the organization built from the ground up. Its pace shapes the choice among these, while its ambition shapes the use cases it picks and their closeness to the frontier. Leadership and the transformation office should be aligned on a clear ambition, and the AI strategy and expected place in the AI ecosystem should be defined before use cases are prioritized. This guidance comes from the agent playbook of Anthropic's forward deployed engineering team.